**Q: Admin here. How do I stop Windows users of Claude Desktop on 3P from attaching network folders altogether?**

List only local folders in `allowedWorkspaceFolders`, the managed configuration setting that restricts which paths users may attach as workspace folders. Users of Claude Desktop on third-party (3P) may attach only folders inside a listed root, so a list with no network locations keeps network folders out. An example value for the setting:

```json
["~/Documents/Claude"]
```

Make sure each listed folder really is local on your devices, since a redirected Documents folder is a network folder. This restriction keeps users away from folders that Windows holds available offline through Offline Files, where a shell command in a task can delete a file. The setting doesn't limit local MCP servers, which run as the user.